**Q: In Claude Managed Agents, can I pin an agent to US inference, and if I do, is every session of that agent locked to it?**

You can pin it, and a single session can still differ. The July 2026 Claude Cookbook recipe "Data residency: pin an agent's inference geography" pins a Claude Managed Agents agent to US-region inference, meaning the model runs in the US region, by setting `model.inference_geo`. It also shows how to confirm the pin on a session. The setting works alongside a workspace-level policy called `allowed_inference_geos`, so take your workspace's policy into account when you configure the agent. To change the geography for one session only, override it with `agent_with_overrides`.